**Trying out an encryption key on a workspace before committing to it**

*I'd like to attach a test key to our Anthropic workspace through Terraform, see that it works, and put the real key on later. Any problem with that?*

Yes: the attachment is permanent. Once a key is attached to a workspace, you can't detach or replace it. Using a different key means creating a new workspace with that key, so the workspace you tested on would stay tied to the test key.

Two more rules apply with the Anthropic Terraform provider. Grant Anthropic access to the key before you attach it. And once any workspace uses an `anthropic_external_key` resource, that resource's `provider_config` can no longer be changed.